**Q: Found what looks like a bug: a value from the Compliance API's `/settings` endpoint disagrees with what our administrator saved. Should I report it?**

A mismatch like that can be expected behavior. `GET /v1/compliance/organizations/{org_uuid}/settings` returns effective organization settings, meaning the enforced state, and that can differ from what an administrator configured. Four things are applied before you see a value:

- regulatory restrictions, such as HIPAA
- feature-availability rules
- defaults for the organization type
- dependencies between features

As one example of a dependency, `code_execution_network_egress_enabled` comes back `false` whenever code execution is off, whatever was last stored for it. Read each row as what is in force for the organization at the moment of the request, and check whether one of those four layers explains the difference.